**The Files list in my project is gone after the device copy, and there's a folder listed instead. Do I have to re-select that folder too?**

Yes, if you run Claude Desktop 20.3155.0 or later. After an administrator copies Claude Desktop on third-party (3P) data to a new device, the project's page lists the folder that holds your added files in the **Folder** row, and it no longer lists the files under **Files**. That folder counts among the ones you select again for projects that you use from Chat. Click **Add** next to **Folder**, select **Choose a different folder** (select **Choose a folder** first if the menu shows that), pick the same folders including this one, and start a new conversation in the project.